# Questions About zoomSdk Calls in the In-Meeting Apps Guide

These answers come from the In-Meeting Apps guide in the Zoom plugin of Anthropic's knowledge-work-plugins repository. Its SDK samples import `zoomSdk` from `@zoom/appssdk` and pass a `capabilities` list to `zoomSdk.config()`.

**What does the quick start configure?**
It lists `shareApp`, `getMeetingContext` and `getUserContext`, with `version: '0.16'`. After that first call it reads `meetingID` from the result of `zoomSdk.getMeetingContext()` and then calls `zoomSdk.shareApp()`.

**Which capabilities does the poll sample use?**
Four of them: `shareApp`, `getMeetingContext`, `getMeetingParticipants` and `sendAppInvitation`. To bring others in, it calls `zoomSdk.sendAppInvitation()` with `action: 'open'` and a `message`.

**How is the meeting timer/agenda sample set up?**

```javascript
await zoomSdk.config({
  capabilities: ['getMeetingContext', 'shareApp']
});
```

Its agenda items each have a title, a duration in minutes and a status of `pending`, `active` or `completed`. Once per second the timer ticks and broadcasts its state, and it triggers an alert when the elapsed time of the current item reaches that item's duration.

**What do those three samples have in common?**
Both `shareApp` and `getMeetingContext` appear in all three capability lists.

**Where does `runRenderingContext` come in?**
Two app types in the guide rely on it. An immersive app, built on the full-screen Layers API, uses it together with `drawParticipant`. Camera mode, a virtual camera overlay, starts with `runRenderingContext({ view: 'camera' })`.